**Q: Is the MCP Enterprise Interest Group actually planning to publish anything, and when?**

Its charter, first filed on 2026-04-13, lists four discussion outputs, all with the status Planned. The Enterprise Pain Points Catalog has a target of Q2 2026, with Raghu Chandra as champion. The other three are targeted for Q3 2026: Healthcare & Compliance Use Cases (PHI, BAA), championed by Aman s; Enterprise Auth Requirements, meant as input to the Authorization Interest Group; and a Gateway Deployment Patterns Document. The champions for those last two are listed as TBD. None of the four is binding, because a Model Context Protocol (MCP) Interest Group like this one doesn't produce binding deliverables.